**Resource templates in MCP**

A resource template in the Model Context Protocol (MCP), specification version 2026-07-28, is how a server exposes parameterized resources. A resource is data that gives a language model context, identified by a URI. Where a plain resource has one fixed URI, a template holds a URI template as defined in RFC 6570. For files in a project directory, a server could publish this one:

```json
{
  "uriTemplate": "file:///{path}",
  "name": "Project Files",
  "description": "Access files in the project directory"
}
```

Here `{path}` is the argument. The MCP completion API may be used to auto-complete such arguments.